**Lab exercise: date a Claude API stream from its contents**

Claude streams responses as server-sent events (SSE). Each observation below comes from a saved log. Decide whether it fits the format that Claude API version `2023-06-01` introduced or the format that came before it.

1. The text arrives as `" Hello"`, `" Hello my"`, `" Hello my name"`.
2. The text arrives as `" Hello"`, `" my"`, `" name"`, `" is"`, `" Claude."`.
3. The events carry data but no event name.
4. The log contains `data: [DONE]`.
5. A response includes an `exception` or `truncated` value.
6. A named event has a type that the client's parser has never handled, although the `anthropic-version` header has not changed.

**Answers**

1. Earlier format. Each event repeats all the text produced so far.
2. `2023-06-01` format. That version made completions incremental, so a client joins the pieces to obtain the full text.
3. Earlier format. These are data-only events, and `2023-06-01` turned all events into named events.
4. Earlier format. The `data: [DONE]` event was unnecessary, and `2023-06-01` removed it.
5. Earlier format. Both legacy values were removed from responses in `2023-06-01`.
6. Consistent with the `2023-06-01` format. Streaming event types are enum-like output values, and Anthropic may add variants to those within a version. Anthropic generally will not break usage that follows the documented API reference, but a parser that fails on an unfamiliar type is assuming that the list of types is closed.